A manufacturing client of a maintenance-manual search product receives a long set of bucket instructions. Its IT team writes back asking whether they must do every step, and whom to call if a command fails.

When a customer sets up their own Google Cloud Storage bucket for Enterprise Frontier Safeguards (EFS), in beta on Claude Platform, the vendor should answer both questions when it hands over the Cloud Storage setup steps. The client does only the Google Cloud steps, and does them with the Terraform file and the two `terraform` commands that the vendor takes from the Claude Console. Those commands carry the client's user profile ID. Every other step in those instructions belongs to the vendor. If something fails, the client brings the failure to the vendor that supplied the file and commands.